The deployment directory, on the first host if more hosts were added later, is where you print the certificate authority (CA) fingerprint of a Claude Enterprise MCP tunnel running under Docker Compose. Provided the release is 3.0.0 or later and the install isn't using your own server certificate, the file to read there is `data/ca.crt`, with this command:

```bash
sudo cat data/ca.crt | openssl x509 -noout -fingerprint -sha256 | cut -d= -f2 | tr -d : | tr A-F a-f
```

Compare the printed value with the CAs under **Certificates** on the tunnel's page.